**The `url` source for images and documents on a self-hosted server**

A `url` source in a user message points to an image or a document by its web address. On a self-hosted Claude Managed Agents server, the content behind it loads if the server calls the Claude API with no model gateway in between. In any other setup, the model receives the URL alone. The alternatives are a `base64` source, which suits both images and documents, and a `text` source, which is available for documents.